"Analyze your brand presence and sentiment in AI" is the tagline of a plugin listed in the Claude marketplace on claude.com. A user who wants to study how a brand shows up in AI can add this plugin to Claude through the "Add to Claude" link on its page. The plugin takes the form of an MCP server, which provides Claude with tools to call, and its name is Conductor.